A retired teacher wants to subscribe to Claude Pro from his desktop browser. He normally pays his recurring bills by bank transfer and is looking for that choice at checkout.

On the web, he will need a card. Claude Pro, Max, and Ultra subscriptions purchased on the web accept only credit or debit cards, so a debit card is fine but a transfer is not an option.

The rule is different for the mobile apps. For subscriptions made through Claude for iOS or Claude for Android, the Apple App Store or Google Play determines which payment options are available. If he subscribes that way, the app store handles the payment, and he manages his payment method and receipts through his app store account.